To put a custom Agent Skill in the hands of everyone in a workspace, upload it through the API: all workspace members can then use it. This is workspace-scoped distribution, and the Skills API is what provides it. Architects planning a rollout should check the platform first, because Claude Models on Google Cloud (Anthropic managed) handles the sharing of Skills in a different way.